A contractor named Jonas joins a data-pipeline project, and the team lead hands him a long string beginning with `sk-ant-`, saying only that this is how the team gets access. Jonas has Claude Code installed in his terminal and wonders where the string goes.

That string is an Anthropic Console API key, and Claude Code in the terminal can authenticate with it through the environment variable `ANTHROPIC_API_KEY`. The order is to export the key first and start the program second:

```
export ANTHROPIC_API_KEY=sk-ant-…
claude
```

Jonas replaces `sk-ant-…` with his full key. This method applies when the organization has provisioned access through a Console API key. Organizations on a paid Claude plan follow a different route, in which the user runs `claude`, then `/login`, and approves the request in the browser.